**Glossary: conversation check (Claude API reference)**

Wherever the Claude API reference says "conversation check," it means the prefix check. That check runs on models with preserved thinking, such as Claude Opus 5.6 and Claude Haiku 5.5. It confirms that the `system` prompt, `tools`, and earlier messages ahead of a resent thinking block still match what Claude saw when it wrote the block. The 400 error for a failure uses matching wording and says the block `is bound to a different conversation`. Both names describe one mechanism.